# Team Memo: Rules for Answering Permission Prompts from Workflow Threads

**Scope:** our Python clients for Claude Managed Agents (beta, `managed-agents-2026-04-01`) when the agent uses dynamic workflows, the feature that lets it write multi-agent programs and start workflow runs.

**Rule 1: respond to the event, not the status.** A run's thread can wait on us while the session still reads `running`. Handle each `agent.custom_tool_use` as it arrives on the stream. Code that acts only after an idle with `requires_action` leaves the thread waiting.

**Rule 2: run only allowed calls.** Read `evaluated_permission`. In this snippet, `approved_by_user` is our own prompt.

```python
match event.evaluated_permission:
    case "allow":
        allowed = True
    case "ask":
        allowed = approved_by_user(event.name, event.input)
        client.beta.sessions.events.send(
            session_id,
            events=[{
                "type": "user.tool_confirmation",
                "tool_use_id": event.id,
                "result": "allow" if allowed else "deny",
            }],
        )
    case _:
        allowed = False
```

The decision on an `ask` call goes out before the tool runs. We execute the tool and send `user.custom_tool_result` only when `allowed` is true, and a value that is neither `allow` nor `ask` never runs.

**Rule 3: cover built-in and MCP tools.** If the agent's built-in or MCP tools ask for confirmation, the loop needs a branch that answers every `agent.tool_use` or `agent.mcp_tool_use` event whose `evaluated_permission` is `ask`.

**Rule 4: no blanket approval.** That branch must make a real decision. Allowing every call turns an `always_ask` policy into `always_allow` in practice.